CRED reported that Claude Code, Anthropic's command line coding tool, doubled its pace of delivery: "Our execution speed has improved by 2x, allowing us to deliver features and fixes faster." Anthropic's customer story adds that quality held up. With Claude Code powered by Claude Sonnet 4.0, the Indian fintech company achieved a 10% increase in test coverage across existing codebases, and better solution documentation in the streamlined workflow led to more reliable commits.